Writing up a cost-cutting plan for a fleet-maintenance log classifier, a developer reaches the heading "What could make this wrong?" His plan skips many model and effort combinations on the Claude API, and he needs to say which belief justifies the skipping.

His method is a model × effort staircase walk, which tests only cells along the edge of acceptable quality in a grid of model tiers and effort notches. Its load-bearing assumption is that at fixed effort, quality rises with model tier. The plan should name this assumption explicitly.

It held in every measured pair of Claude tiers, but it can bend. Where it does, the walk mis-prunes, discarding cells on a wrong inference. Catching that error is part of what the registered confirm run, a confirmation run written into the plan ahead of time, exists to do, so the plan should keep that run.